Kenji uploaded his fintech company's decks and logos to standalone Claude Design at claude.ai/design, and Claude generated a design system, the reusable set of colors, typography, components, and layout patterns. The swatches look right in a list, but he can't tell whether a real page will feel like the brand, and he doesn't want colleagues to find out first.

The way to validate it is to create a test project and check whether the output matches the brand. Prompts like these work, with the brackets filled in:

- "Create a landing page for [your product]."
- "Design a dashboard showing [relevant metrics]."
- "Make a one-pager about [a topic your team commonly presents on]."

Kenji might request a dashboard of monthly signups and compare it with the company's live product. If the match is poor, he can upload additional or different assets.